In a Claude Enterprise organization with the HIPAA configuration, running an app below the minimum version produces a different symptom in each product. A developer using Claude Code finds that every request fails, with a message stating both the required version and the installed one; that message is an `API Error`. A developer using Claude Desktop is told that the **Code** tab can't be used further until the app is updated, and that notice is the **Update required** dialog. Anthropic raises the minimum over time.